**Permission controls in the Claude Agent SDK**

The Claude Agent SDK's permission controls govern how Claude uses tools. They come in three forms: permission modes, hooks, and declarative allow/deny rules. Modes and rules set out which tool calls are allowed automatically. A call that still needs approval after those checks is handled by the `canUseTool` callback, a function the application supplies to make that decision.